The `data-studio-blend-and-join` skill belongs to Data Studio Skills - Automations.app, a plugin in the Claude marketplace for Google Data Studio dashboards. It diagnoses two problems in Data Studio blends, which join data across sources: duplicate totals and missing rows. To do so, it matches grain, keys, join type and filters across the blended sources.